**Q: New here. Claude pulled files from Drive in one Slack channel, and in another channel it says it can't reach Drive. Is it broken?**

Probably not. With Claude Tag (Claude in Slack), access in a channel belongs to that channel. Each channel has its own connections, the tools an admin linked for it, such as GitHub or Drive. When Claude says it can't reach something in a channel, the likely cause is that this channel wasn't granted that access.

You can check by following the **Configure** link in the footer of any Claude reply in the channel. The **Tools and access** tab lists the channel's **Connections**. You can view that list but not change it on that page, so ask an admin about adding the missing connection.